After reorganizing folders in her game studio's repository, Amara saw the pull request check reject the review rules with "this names no fact and no usable classifier". The name it objected to was `repo/change_risk`, which had worked before the move.

The message is a policy file refusal from Claude Approvals, the GitHub pull request check that reports who still has to approve. The first step is to compare the name with the facts that a policy can refer to. A name of the form `repo/<name>` refers to a classifier with its own definition file, so Amara checks that this file loads:

```
.claude/classifiers/change_risk/def.yml
```

The general path is `.claude/classifiers/<name>/def.yml`. Location counts as well: the definition has to be beside the policy file or in a directory above it. The refusal can't wait, because it makes the whole policy file unusable.